# How to set, read and delete organization spend limits with the Anthropic Rust SDK

Spend limits for an organization are a beta resource in the Anthropic Rust SDK (anthropic-sdk-rust), reached through `client.beta().organization().spend_limits()`. The resource has exactly four methods: `retrieve`, `list`, `delete` and `set`.

**1. Write a limit.** Use `set`, since the resource has neither `create` nor `update`. It sends `POST /v1/organizations/spend_limits` and gives back a `BetaSpendLimit`.

```rust
// set_params: SpendLimitSetParams
client.beta().organization().spend_limits().set(set_params).await
```

**2. Read one limit.** `retrieve(SpendLimitRetrieveParams)` requests `GET /v1/organizations/spend_limits/{spend_limit_id}`. The result has the same type that `set` produced, `BetaSpendLimit`.

**3. Read the collection.** `list(SpendLimitListParams)` requests `GET /v1/organizations/spend_limits` and returns `Page<BetaSpendLimit>`.

**4. Read the effective listing.** The nested `effective()` resource has a `list` method of its own, with a different parameter type and a different result.

```rust
// effective_params: EffectiveListParams
client.beta().organization().spend_limits().effective().list(effective_params).await
```

That call goes to `GET /v1/organizations/spend_limits/effective`, and its page is `Page<BetaSpendSummary>`. A function written to accept `BetaSpendLimit` values will not take these items.

**5. Remove a limit.** `delete(SpendLimitDeleteParams)` sends `DELETE /v1/organizations/spend_limits/{spend_limit_id}`. What comes back is a `SpendLimitDeleteResponse`, not the `BetaSpendLimit` type that steps 1 and 2 return.

Only `retrieve` and `delete` have a `spend_limit_id` in their paths. Both `set` and `list` address the collection path `/v1/organizations/spend_limits`, one with `POST` and the other with `GET`.